**Keeping memory edits when a self-hosted session is stopped early**

To have an agent's changed memory files uploaded when you interrupt a self-hosted Claude Managed Agents session, stop the worker by cancellation. That route preserves the upload and the removal of the memory store directories, and gives up only the final sync that a normal session end performs. A hard kill bypasses every teardown step. The distinction applies to `EnvironmentWorker`, the SDK worker that manages memory stores in Python, TypeScript and Go.